**Q: Steps to make a project in Claude?**

Start a new project and give it a name. Then describe the project and what you hope to achieve, for example: "I would like to make brand guidelines to write a series of case study blogs for my flower business." Confirm to create it. A project, which is a workspace with its own chats, knowledge base and instructions, also has a visibility setting: private is for personal use, and public is for team collaboration. Sharing a project with other members of your organization is available on Claude for Work plans (Team and Enterprise). After creation, you can add instructions and upload files.